**Post-processing checklist for QuickDesign videos**

Once the segments of a video have been generated with the `quickdesign` command-line tool, the QuickDesign CLI skill in Anthropic's claude-plugins-community repository describes three finishing operations: joining, captioning and upscaling.

☐ **Join the segments.** A text file lists the clips, one line per clip in the form `file 'seg1.mp4'`. The concat demuxer in ffmpeg reads that list and writes a single file. With `-c copy` the operation is mux-only, and the skill notes that it causes no quality loss.

```bash
printf "file 'seg1.mp4'\nfile 'seg2.mp4'\n" > /tmp/concat.txt
ffmpeg -y -f concat -safe 0 -i /tmp/concat.txt -c copy final.mp4
```

☐ **Add captions if they are wanted.** Subtitles are applied after generation, in karaoke style. Real automatic speech recognition (ASR) produces them, as opposed to text burned into the picture by the video model. The details are in `references/auto-subtitle.md`, which is also the starting point when a user wants captions on an existing video.

```bash
quickdesign video subtitle ./final.mp4 \
  --style tiktok --language en \
  -o ./final-subbed.mp4 --wait
```

☐ **Upscale if the result is too low-resolution.** Topaz video upscale handles this case, and its card is `models/topaz-video-upscale.md`. The order matters here: the skill treats the upscale as a post-pipeline step and runs it after concatenation, on the joined video.

Of the three, joining applies to multi-segment videos, while upscaling is triggered by a final video whose resolution falls short.